Historical data in the Claude Code Analytics API is retained and stays accessible through the same endpoint that serves recent days. No deletion period is specified for it. To look back, set `starting_at` to the earlier UTC date in YYYY-MM-DD format. Each request covers a single day, so reviewing a longer stretch of past Claude Code usage means querying each date in turn.